**Do big tool results need setup in Claude Managed Agents?**

A developer who expects a very long result from a `bash` command or from a tool on a connected MCP (Model Context Protocol) server has nothing to enable in Claude Managed Agents. Results from either kind of tool, built-in or MCP, are handled the same way once they pass the limit. That limit is measured by character count: anything over 100,000 characters is saved to a file in the sandbox, and token count is not the measure. The feature responsible is the automatic large tool output offload.